**Which Claude Code surfaces share settings files**

Claude Code's settings files, the JSON files such as `~/.claude/settings.json` that configure its behavior, are shared by every form of Claude Code running on your machine. The terminal, the VS Code extension, the JetBrains extension and the desktop app all read the same files. A cloud session is the exception. It runs on a different machine and reads only some of the settings files.